**Keeping a log of one workflow run and its threads**

An audit log for a single workflow run in Claude Managed Agents needs four kinds of entry: the run's creation, its switches between running and idle, the start and end of each phase, and the threads that it creates. Creation comes from `workflow_run.created`. The switches come from `workflow_run.status_running` and `workflow_run.status_idle`, and phase boundaries come from `workflow_run.phase_started` and `workflow_run.phase_ended`. For threads, match the run's id against `workflow_run_id` on each `session.thread_created` event.